One effort level in the Claude Agent SDK for Python was tied to a single model when it was introduced: as described for version 0.1.74, it was specific to Opus 4.7, and any other model used `high` in its place. That release extended the `effort` Literal in two types, `AgentDefinition` and `ClaudeAgentOptions`, with the new value, spelled `"xhigh"`.

```python
# As described at 0.1.74: falls back to high on models other than Opus 4.7
opts = ClaudeAgentOptions(effort="xhigh")
```